`glab config set` and `glab config edit --local`, commands of the GitLab command-line tool `glab`, were restricted in Claude Code 2.1.323 (November 12, 2026). Inside Claude Code's Bash sandbox, `glab config set` was changed to fail read-only when it is run without `--global` or `--host`, and `glab config edit --local` was changed to fail the same way. Run these commands outside the sandbox.